**Q: How long should the text be that tells Claude when to use my plugin's agent, and what has to be in it?**

That text is the `description` field in the agent file's frontmatter, which defines when Claude should trigger the agent. The agent-development skill in the plugin-dev toolkit for Claude Code plugins says the description must be 10-5,000 characters long and must include triggering conditions and examples. It also gives a narrower target: 200-1,000 characters with 2-4 examples is best. The format it recommends opens with the condition and then names scenarios in prose:

```
Use this agent when [conditions]. Typical triggers include [scenario 1 in prose], [scenario 2 in prose], and [scenario 3 in prose]. See "When to invoke" in the agent body for worked scenarios.
```